**Mandatory codes, yet unlabeled spend remains**

A field-services company made its job code mandatory for new Claude conversations. A month later, the billing administrator still sees spend under "No tag." Many technicians use Claude on their phones.

On Claude Enterprise, setting a tag to "Required" for chats and sessions produces a prompt, not a block. Claude asks for a value where it can, but some work still goes untagged. That includes work in:

- Claude Mobile
- Claude for Office
- Claude in Chrome
- voice mode
- incognito chats
- the Claude API
- Remote Control
- background sessions
- Cowork scheduled tasks
- Claude Code versions earlier than 2.1.345 in the terminal and VS Code

Updating Claude Code closes the last gap. The technicians' mobile usage stays untagged, so the administrator should expect a "No tag" row in Spend by tag.